**Our review tool shows individual `anthropic_access` events from Claude's Access Transparency. Is there any API that can back up the claim "this exact event was logged"?**

Yes. The transparency log, a beta part of Access Transparency that you read through the Compliance API, serves inclusion proofs. An inclusion proof shows that one event sits at a given position in your organization's append-only log. Request it like this:

```text
GET /v1/compliance/transparency_log/inclusion?leaf_index={index}
```

`leaf_index` is a required integer query parameter, and it must be zero or greater, so `0` is a valid value. The only other parameter is `organization_id`, an optional string. Endpoints and response shapes can change during the beta, and every transparency log endpoint returns `404` until your first Access Transparency event after enablement creates the log.